**Code Review defaults: review level and review timing**

Code Review, Claude Code's reviewer for GitHub pull requests, has two settings that an Owner or Claude Ship admin chooses after setup, both in Organization settings > Claude Ship on claude.ai. The first is the default review level for the Claude organization, which sets how thorough reviews are. The second is when reviews run, which can be set for each repository or for a whole GitHub organization. Spend rises with a higher review level, and it also rises when reviews run more often.